A furniture maker named Anselm strikes the phrase "just following up" from a drafted email to a design studio. He never talks that way, and he doesn't want to make the same cut again next week.

The outreach-composer skill in Anthropic's Small Business plugin covers this. After the owner edits a sequence, the skill tells Claude to fold every correction into the shared voice profile file, `../../../shared/voice-profile.md`, and then confirm in one line:

```
Updated. Cut "just following up" from message 2 and noted it in your voice
profile so it won't come back.
```

The confirmation tells Anselm that the edit was made and that it was recorded in his voice profile. The skill says that the last clause, about the correction not coming back, is what makes it feel like it is learning rather than being re-corrected every week.